**`ZOOM_VIDEO_SDK_KEY`**

`ZOOM_VIDEO_SDK_KEY` is a required environment variable in the Video SDK Unity reference of the Zoom Plugin, the partner-built Claude plugin in anthropics/knowledge-work-plugins. The reference describes its use as "Video SDK credential pair (server use)". Its value is found in Zoom Marketplace -> Video SDK app -> App Credentials, the same place that holds `ZOOM_VIDEO_SDK_SECRET`.